To get a refresh token from an identity provider that accepts `offline_access` but omits it from `scopes_supported`, Claude Desktop on 3P has to be told to ask anyway. The same applies when a managed MCP server's entry uses `authorizationUrl` and `tokenUrl`, because the app then reads no list of supported scopes. Turning `oauth.appendOfflineAccess` On in the `managedMcpServers` entry does this (Google is the exception, where it stays unset). Nothing is added when neither the MCP server nor `scope` names a scope, which is why `scope` should be filled in.